The Neon plugin is an entry in the Claude plugin marketplace, at claude.com/marketplace/plugins/neon. Its listing says that it lets users manage their Neon backend, and it names two components that do this work: the Neon agent skills and the Neon MCP Server. The backend in question includes services such as Lakebase Postgres, Object Storage and Functions.